**A Claude Tag bundle's Where it applies list**

**Where it applies** is the list on a Claude Tag bundle that names the places the bundle covers. A bundle is a group of access items, such as connectors to outside services, and a Slack channel can get a connector from a bundle that applies there. When a channel is missing a connector that a bundle holds, add the channel to the bundle's **Where it applies** list instead of assigning access on the connector's own page. Moving the work to a channel the connector already covers is another option.